A property-management firm routes tenant maintenance requests with Claude, and it changes models whenever someone has a hunch. The developer wants a repeatable way to decide. Anthropic's method for measuring cost and quality on a real workload has four steps.

1. Pull a few tasks from production logs, weighted like real traffic. Write an outcome check for each, such as whether the ticket closed, and record cost per task beside the score.
2. Baseline the model tiers across effort levels, not only the default, and plot score against spend.
3. If the curve shows a gap that effort can't close, add the multimodel strategy that fits (an advisor consulted on hard decisions, or an orchestrator delegating bulk work) and re-run the suite.
4. Run the winner in shadow on a slice of traffic before cutover, then keep the suite running.